**I set a 600-second latency budget in the Claude Cookbook multi-agent latency recipe. I assume the code cuts the run off at ten minutes and tells the agents about the deadline in their prompts?**

Neither happens. In "Multi-agent teams under latency pressure and budgets", a latency budget is a second number on the clock line that every agent sees before each turn:

```
[elapsed 252s / 600s]
```

No prompt text comes with it, so that number is all any agent is told about the budget. The value is in seconds and is only displayed. The Python `TeamClock` class shows it when set and never enforces it. The intent is that the team paces itself against the figure. The recipe defaults to `claude-fable-5-1`, and the approach has not been fully tested on Claude Opus 5 and earlier models.